Jaclyn Rice Nelson is the co-founder and CEO of Tribe AI, and Pooja Brown is its CTO. Anthropic interviewed the two executives for a customer case study about scaling Tribe AI on Claude. The conversation covered being both an Anthropic partner and a Claude customer, managing risk for regulated customers, and what enterprise leaders can take from Tribe's experience.